**After the PHP SDK upgrade, my positional `requestOptions` on `$client->models->retrieve()` seems to land in the wrong slot. Did the signature change?**

It did. The Claude PHP SDK for API version `2026-10-21` removed the `betas` parameter from both `$client->models->retrieve()` and `$client->models->list()`. With that parameter gone, `workspaceID` and `requestOptions` each sit one position earlier in both methods.

Any call that passes those arguments by position needs the old `betas` slot taken out, even if you never sent a beta. Passing `betas` by name fails in a different way, with `Error: Unknown named parameter $betas`. When you do want a beta header, use the beta namespace:

```php
$page = $client->beta->models->list(betas: [$beta]);
```